**Deciding whether to touch the thinking settings at all**

A teammate on a music school's practice assistant proposes a sprint to "optimize reasoning," though no one has reported a problem. The lead developer wants criteria before agreeing.

The assistant uses adaptive thinking on the Claude API, in which Claude decides per request whether and how long to think. By default it thinks as much as the request and the model's default effort (how readily it thinks) call for. That default should stay until the team's own tests reveal too much or too little thinking.

Four symptoms justify a change:

- Long reasoning appears on requests that don't need it.
- A request that needed care gets a quick, shallow reply.
- Only some turns in a conversation are hard.
- The model answers without thinking unless asked, which `thinking={"type": "adaptive"}` addresses.

If testing shows none of these, the sprint can be spent elsewhere.